**MDM examples repository for Claude Code**

The MDM examples repository, at https://github.com/anthropics/claude-code/tree/main/examples/mdm, holds starter templates for deploying Claude Code managed settings, the policy an organization enforces on developers' machines. Templates are provided for four tools: Jamf, Iru, Intune, and Group Policy. They relate to the MDM or OS-level delivery mechanism, in which policy arrives as a macOS configuration profile or a Windows `HKLM` registry value.